An IT manager at a university runs separate Anthropic workspaces for several departments and wants to learn how a tracing export defines which of them it takes in. The Anthropic Terraform provider, in public beta, exposes this through the `anthropic_telemetry_destination` data source.

A destination is an OpenTelemetry OTLP/HTTP endpoint that belongs to an organization, and a workspace's spans go to every enabled destination that covers it. The read-only `workspaces` attribute says which of the organization's workspaces the destination covers. It has three read-only nested attributes: `all`, `exclude` and `include`.

The schema lists no fields under `workspaces.all`, `workspaces.exclude` or `workspaces.include`. The manager can refer to those three names after looking the destination up by its `destination_id` (`tdst_...`), but the schema gives him no documented field inside any of them to read.